**A user types "also check the tests" while Claude is mid tool loop. How do I pass that along without derailing the current job? Same approach on every model?**

The approach depends on the model. On most Claude models that support mid-conversation system messages, such as `claude-opus-5-6`, relay the follow-up as a `role: "system"` message in `messages`, placed after the next tool result. That lets Claude fold the input into the work underway instead of treating it as a fresh request to switch to.

Claude Sonnet 5.5 and Claude Haiku 5.5 are the exceptions. For those two, add the user's words as a `text` block after the last `tool_result` block, inside the same `user` message of your Messages API request.